A 3D-printing shop keeps one Azure virtual machine that drafts product descriptions with Claude. The machine has been given its own identity, and the developer now asks where the code actually picks up proof of it.

For Workload Identity Federation (WIF) with the Claude API, that proof is a JSON Web Token (JWT) issued by Microsoft Entra ID for the managed identity. On VMs and VM Scale Sets it comes from the Azure Instance Metadata Service (IMDS), a local endpoint available once the identity is attached:

```
URL:     http://169.254.169.254/metadata/identity/oauth2/token
Header:  Metadata: true
Version: api-version=2018-02-01
```

The workload requests a token for the tenant's Claude API audience and then exchanges it at `POST /v1/oauth/token` for an Anthropic access token. This address applies to VMs and VM Scale Sets only, because App Service, Functions and Container Apps cannot reach IMDS.